High-level design decisions stay with the engineer, and so does any work that depends on organizational context or "taste." Tasks that are easy to verify, well-defined or repetitive are the ones engineers use AI for. This is how engineers themselves describe the line between their work and the work they give to AI, as reported in Anthropic's 2026 Agentic Coding Trends Report.